`session->getMyself()` returns the local user in the Zoom Video SDK for Windows, and the Zoom plugin's screen share guide uses it to filter out that user's own share. Inside `onUserShareStatusChanged`, the app compares the sharing user `pUser` with this value and returns early when they match. Without that check, the local user sees their own share.

```cpp
IZoomVideoSDKUser* myself = session->getMyself();
if (pUser == myself) {
    return;  // Don't subscribe to our own share
}
```